A company that wants to extend its safeguards setup on Claude Platform to its own customers needs Anthropic's approval to do so, because Enterprise Frontier Safeguards (EFS, beta) is otherwise restricted to the organization's internal use. Eligibility is a separate and earlier gate. If Anthropic has not yet approved the organization for EFS, the first step is to submit an application.